`cache_miss_reason` is the object inside the `diagnostics` field of a Claude API response that carries the finding of cache diagnostics, which compares a request with the previous one. It is a discriminated union on `type`, with six values. Four of them, `model_changed`, `system_changed`, `tools_changed` and `messages_changed`, identify the first point where the requests diverged. The remaining two, `previous_message_not_found` and `unavailable`, indicate that no comparison was produced.